**Shorter monthly closes for high-growth tech companies**

Automating complex accounting tasks and shortening the monthly close are the two jobs for which one accounting software provider to high-growth tech companies uses Claude. That provider is Campfire. In Anthropic's collection of customer stories it appears under the title "Campfire accelerates accounting with Claude," categorized as a small financial services company in North America that builds on the Claude Platform.